**Why `compaction_control` is absent from Rust**

`compaction_control` configures client-side compaction, a beta feature that a tool runner performs by summarizing a Claude conversation and replacing its history. The option depends on having a tool runner, and the Rust SDK for the Claude API has none, so Rust does not support it. This differs from SDKs such as Go or Java, which include a tool runner but omit the option. Rust code should use server-side compaction at a token threshold.